`enqueued_batch_requests` is an example of a limiter type that the list endpoints of Claude Platform's Rate Limits API can return but that you can't set. Including such a type in a Set Workspace Rate Limits request produces a 400 error. Clearing an override, done by sending `value` as `null`, follows a looser rule than setting one. Every settable type, meaning the model group types, the fast mode types `fast_itpmca` and `fast_otpm`, and `tool_uses_per_second`, can be cleared on any `model_group`, `web_search`, or `batch` group.